**The `sub` claim as the account key**

`sub` is the ID token claim that identifies a person to your app in Sign in with Claude (beta). Use it, and not the email address, to find the user's account. When an account already has that `sub`, start your own session for the user. The value is stable across every sign-in by one person to one OAuth app. It differs between apps, though, so the same person has one `sub` in your test app and another in your production app.